Two requests per step is the workaround inside a wedding caterer's planning app. One call asks Claude to write out a plan, and a second call exposes the supplier lookup. The developer pastes the plan from the first call into the second.

The Claude API accepts both needs in one request. With the Python SDK, the `thinking` parameter turns on adaptive thinking, where Claude can reason before acting, and `tools` lists the functions that it may call:

```python
client = anthropic.Anthropic()

response = client.messages.create(
    model="claude-opus-5-6",
    max_tokens=16000,
    thinking={"type": "adaptive", "display": "summarized"},
    system=SYSTEM,
    tools=[get_record],
    messages=messages,
)
```

Here `SYSTEM` is the system prompt string, `get_record` is the tool definition and `messages` is the conversation history. Setting `display` to `"summarized"` gives the thinking blocks text to print. The developer shouldn't expect a thinking block every time, since claude-opus-5-6 can skip it when the next step is obvious.